Timing a Claude API message thread correctly depends on when the clock starts and which network is used. A thread removes the repeated upload of conversation history on calls after the first. The clock must therefore start before the request is sent, and the test must run over the uplink that production uses. A timing that breaks either rule misses the very thing the thread removes.